**I figured the tiles and checkpoints in Anthropic's Access Transparency log were a proprietary format. Where is the byte layout specified?**

They follow open specifications. The wire formats for tiles, entry bundles and checkpoints in the Access Transparency transparency log (beta, served through the Compliance API) come from C2SP tlog-tiles (https://c2sp.org/tlog-tiles) and C2SP signed note (https://c2sp.org/signed-note).

Under tlog-tiles, a log is served as signed checkpoints, which commit to every entry so far, plus static, cacheable tiles of hashes and entries. Tooling built for that standard can parse the log's checkpoints, tiles and proofs. A tlog-tiles client that supports ECDSA note keys can compute proofs from the hash tiles, given a thin wrapper that sends the `x-api-key` and `anthropic-version` headers.